**An MCP server can't reach JWKS or introspection**

Sending users back through login accomplishes nothing when the real fault is that a Model Context Protocol (MCP) server can't reach its authorization server's JWKS (key download) or token introspection endpoint. A `401` triggers exactly that new login, so it is the wrong answer. Among the MCP authorization guide's examples, the C# server answers correctly only up to its first download of the keys, while the TypeScript and Python servers have no such limit. The correct answer is a `5xx` status.